Watching her subscription usage, a postdoc sees that her automated proof run settled its target and passed both checks well ahead of the minimum round count. She fears it will keep launching workers anyway. The siege skill of the math-proof plugin (`/math-proof:siege`) tells its judge sub-agent not to. Before round MIN_ROUNDS, once the claims ledger holds a settled [GOAL] line and at least two PROVED [AUDIT] certifications, the judge decides in that same step between two things. It can conclude, or it can raise the goal to a more significant statement and compose a wave of queries for it. The judge is told not to run further waves merely to reach round MIN_ROUNDS or to polish, because "the proof-writing steps that follow do the polishing."